**Scoped validation in the `custom-connector` skill**

The `custom-connector` skill of Anthropic's Claude for Manufacturing plugin forbids a blanket "verified". Its status line reads `validated for <scope>` and lists what remains open. Four kinds of check are recorded separately: fields an admin confirmed, records sampled and compared (with how many), transforms checked, and completeness reconciled against an independent count from the originating system itself. The skill warns that a row count matching the export's own manifest proves the file is internally consistent, not that the underlying query returned everything, and that five records checked verify those records, not every mapping.